# Reference card: what the Compliance API chat endpoints refuse, and why

Keep this card beside any client for the claude.ai chat, file, project and attachment endpoints, which are limited to Claude Enterprise organizations.

## Refused because of the key

| Key type | Prefix | Outcome |
|---|---|---|
| Compliance Access Key, created in claude.ai | `sk-ant-api01-...` | The required type |
| Admin API key | `sk-ant-admin01-...` | 403 Forbidden |

A scope is a permission granted on a key. Only Compliance Access Keys are granted the two scopes involved here. Retrieval of chats, files, projects and attachments takes `read:compliance_user_data` and nothing more. The delete endpoints take that scope plus `delete:compliance_user_data`, so a read-only exporter has no need for the second one.

## Refused because of the parameters

List chats (`GET /v1/compliance/apps/chats`) answers with a 400 error in these cases:

1. In an organization-wide query, which has no `user_ids[]`, an `after_id` cursor is sent under a different `order_by` value from the one that issued it.
2. `user_ids[]` is sent together with `order_by=updated_at`.
3. `user_ids[]` is combined with any `updated_at.*` bound. This pairing is deprecated, and the 400 rejection applies after September 22, 2026.

## Beyond reach with any key

No scope and no parameter brings back a hard-deleted chat. Hard deletion has two routes: a delete made through the Compliance API itself, and expiry of the organization's retention window. How long chat, file and project content stays available is set by the organization's retention policy.